**Ready-made, themed status lines for Claude Code**

Someone who wants a themed status line in Claude Code can start from a configuration that other people have already built. The status line is the bar at the bottom of Claude Code that shows what a configured shell script prints. Two community projects on GitHub offer such pre-built setups, including themes and extra features: starship-claude (martinemde/starship-claude) and ccstatusline (sirmalloc/ccstatusline).